From 200 fellowship candidates in one year to more than 20,000 the next is a 100x increase, and it is the headline figure in one of Anthropic's customer case studies. Anthropic reports that the larger group was reviewed with the help of Claude. The organization behind the numbers is Brian Impact Foundation, a nonprofit focused on using technology to solve social problems.